Capacity planning takes an extra step for organizations that hold a commitment and are moving Messages API traffic to Claude Opus 5.6 from Claude Opus 4.1, 4.5, 4.6, 4.7 or 4.8. Work out how much capacity you need on the new model without counting on Priority Tier. That step doesn't appear for migrations from Claude Opus 5, Claude Opus 5.5 or the Sonnet models.